# Timeline briefing for administrators: Anthropic PHP SDK, December 14 to 22, 2026

This briefing follows five releases of the Anthropic PHP SDK and picks out changes that matter to people who run Workspaces, reports and Claude Tag Bundles.

**December 14, version 1.21.0.** Claude Tag Bundles received read-only repositories. The usage and cost reports took on chat and session tags, and their product filter began to include Claude Meetings. Project tag keys gained `allow_on_chats_and_sessions`. Automatic approvals of spend-limit increases were newly reported, the client's OpenTelemetry spans started to carry the refusal category, and the error code `mcp_server_name_invalid` appeared.

**December 16, version 1.22.0.** Telemetry destinations became supported outside beta. The beta resource shed its deprecated fields, matched the fields of the generally available API, and ceased sending a beta value by default.

**December 18, version 1.23.0.** A Workspace's `safeguards_storage` setting gained the value `none`, which is for zero data retention. Claude Science was added to the product filter of the usage and cost reports. Three error codes were introduced: `organization_mcp_servers_disabled`, `organization_media_urls_disabled` and `schema_compilation_rate_limit_exceeded`.

**December 21, version 1.24.0.** Message creation gained the error code `cmek_not_approved`.

**December 22, version 1.25.0.** Creating and renaming Claude Tag Bundles became supported, and so did Bundle credentials and domains.

Claude Tag Bundle support is split across this period: read-only repositories need 1.21.0, whereas creation, renaming, credentials and domains need 1.25.0. The product filter is split in a similar way, with Claude Meetings arriving four days before Claude Science.